**Last week my hillclimb report displayed the `train_score` I copied over from `summary.json`. I then added per-case values for it, and the copied number vanished. Bug?**

That is the intended behavior. A value such as `train_score` from `summary.json` reaches the report through `variants[].metrics`, which the hillclimb state schema (v2) treats as a fallback for metrics that never show up in any example's `scores`. While no row had the metric, the fallback was used. Once the metric appears per row, the per-variant value is ignored, and the report computes the aggregate from `examples[].results` instead. To see the `summary.json` figure again, that metric must be absent from the `scores` of every example.